**`plugin_name_taken` (Claude API Plugins error)**

`plugin_name_taken` is an error code of the Claude API's organization Plugins resource, and it comes with HTTP status 409. It means that the marketplace already holds the name. The field `plugin_id` gives the Plugin that holds it, though this field can be absent. The error's `details` are a `PluginNameTakenErrorDetails` object:

```
error_code: "plugin_name_taken"
plugin_id: optional string or null
```